**No repair button, so use the front door**

Mirela looks after a beekeeping-supplies storefront on Google Cloud. A recheck of its existing connection to Anthropic fails, and she hunts for a dedicated fix-it screen.

In Claude Platform's Verification Portal, "Couldn't verify access" on refreshing a linked account means that the access might have been removed, never set up, or set up in a way that the portal no longer accepts. Granting it again reuses the linking flow:

1. On the **Linked accounts** page, click **Link account** and enter the same account. For a Google Cloud project, type the project ID and ignore the number that the page lists.
2. Run the setup that the portal shows.
3. Click **I've granted access**, and then **Verify**.

Mirela's project stays linked throughout.